Identity and an email address are what an app receives when its Claude sign-in asks for `openid email`. A name is not part of that set. If your account page has a name field that you want filled from the sign-in, request one more scope in the authorization URL. In Sign in with Claude, offered in beta on Claude Platform, that scope is `profile`.